Older releases of `@zoom/meetingsdk-react-native`, the React Native wrapper for the Zoom Meeting SDK, can need an extra setup step. For wrapper versions before `6.4.5`, the docs note that manual placement of the native Meeting SDK may be required. This is reported by the Meeting SDK React Native setup guide in the partner-built Zoom plugin, part of the GitHub repository anthropics/knowledge-work-plugins, under its step on aligning platform SDK versions.